Consider a test run in which Claude opens a web application, reads what the page shows and interacts with it, never touching another desktop program. Claude's computer use tool, with its screenshot, mouse and keyboard control of a desktop, is not the closest match for that job. Since everything happens in webpages, the better fit is the browser use tool, which operates in your own browser environment and lets Claude navigate to pages, read them and act on them.